**Q: I've been doing analytics for years and have my own list of warning signs. Which ones does Anthropic's `/validate-data` skill treat as red flags?**

The `/validate-data` skill in Anthropic's Data Analyst plugin names five red flags that warrant investigation before an analysis is shared:

- Any metric that changed by more than 50% period-over-period without an obvious cause
- Counts or sums that are exact round numbers
- Rates exactly at 0% or 100%
- Results that perfectly confirm the hypothesis
- Identical values across time periods or segments

The first flag has a condition attached: it covers changes of more than 50% that lack an obvious cause. The skill presents all five as reasons to investigate.